`cma-server check-gateway` tests an MCP gateway for self-hosted Claude Managed Agents by sending it both valid and invalid agent identity tokens, the signed JWTs that name an agent.

```bash
./cma-server check-gateway -config check-gateway.yaml -agent agent_011CYm1BLqPXpQRk5khsSXrs \
  -url https://mcp-gateway.example.com/tickets
```

The `-agent` value is the ID of an agent that the gateway allows, and `check-gateway.yaml` is the command's own settings file. Run it with `sudo` when root owns the signing key.